`MEETING_STATUS_INMEETING` is the Zoom Windows Meeting SDK status that an app must be in before the chat controller, `IMeetingChatController`, is available. Outside a meeting the controller cannot be used, and the partner-built Zoom plugin's chat example lists this as a common pitfall. Its integration code waits for that status in the meeting status callback before calling `onInMeeting`, which initializes chat.

```cpp
void MeetingServiceEventListener::onMeetingStatusChanged(
    MeetingStatus status,
    int iResult
) {
    if (status == MEETING_STATUS_INMEETING) {
        onInMeeting(g_meetingService);
    }
}
```